**Q: Agent SDK version of the commerce-agents demos: how do I run it, and what's different?**

On the Agent SDK path of Anthropic's commerce-agents repository, the prompt, skills and tools are the same as on the Messages API path, but the SDK runs the loop and nothing runs after the turn. Each agent has its own entry point:

```bash
python shopping-agent/runtime-agent-sdk/main.py --once "a two-person tent under $250"
python merchant-agent/runtime-agent-sdk/main.py
```

The first command sends a single prompt to the shopping agent, the customer-facing one, through the `--once` flag. The second opens the merchant agent's console, where you approve staged changes with y/N. A staged change is a merchant write that waits until a person approves it.